Getting a file into a sandbox on a Kubernetes deployment of self-hosted Claude Managed Agents takes two steps: enable uploads through a server setting, and also turn on copying. Some paths stay closed on a self-hosted server even with uploads working. Files don't reach workers that you start yourself, and a client can't download what was uploaded. The feature whose setting enables uploads is the Files API.